A genealogy app keeps pages of transcribed parish records in a long, cached conversation on the Claude API. Turns are cheap until one is declined and retried on a second model, when the cost of that turn jumps.

The cause is that a prompt cache belongs to one model. After a refusal (the declined request), the retry goes to a fallback model, and the conversation is written to that model's cache. The first model's cache doesn't carry over.

Fallback credit addresses this cost. It bills the part of the conversation that was already cached at the cache read price instead. Server-side and client-side fallback apply the credit for the developer. If the app's own code makes the retry, it must send the token from the refusal. The retry remains a separate charge at the fallback model's prices.